# Troubleshooting: unexpected nulls in a cost report

These entries cover null fields in rows from the Claude API's Get Cost By Dimension endpoint (`GET /v1/organizations/analytics/cost`, in beta).

**`group.actor` is null.** Check that `actor` is in `group_by[]`, because the field is populated only then. It stays null for usage with no attributable identity. A reader who is a member able to see only some workspaces also gets null for users' and federated identities' usage. Several null rows are possible: distinct identities that the server cannot render each get their own row.

**A user's `email_address` or `name` is null.** The address is the user's current one, even for most former members. It is null for deleted accounts and system-minted service accounts, and it can be withheld for a former member. The name is null when the user never set one or when the address is withheld, except that it reads `"Deleted User"` for a deleted account or for a former member whose organization hides removed users' names.

**`group.agent_id` is null.** When grouped by, this field names the Claude Managed Agents agent whose session incurred the usage. Usage outside a managed session has none.

**`group.claude_project_id` is null.** This Claude Enterprise dimension is null unless it is in `group_by[]`. It is also null for usage outside a claude.ai Project, for products that do not record a Project, for most usage from before Project IDs were captured, and for some usage that had no Project assigned when it ran.

**`cost.requests` is null.** Grouping by `cost_type` or `token_type` removes the request count, so take it from the ungrouped response. Rows with `product: null` for sandbox or code-execution events count execution spans instead of HTTP requests.